A deputy general counsel is rolling out several legal plugins from anthropics/claude-for-legal and wants to know which answers he gives once and which he gives for each plugin. The split is set out in the `product-legal` cold-start interview. The shared company profile, `~/.claude/plugins/config/claude-for-legal/company-profile.md`, holds practice setting, company name, industry, what the company sells, size, jurisdictions, regulators, risk appetite and escalation names. These should not be asked again once the profile exists. Questions tied to one plugin stay per-plugin: playbook positions, review framework, house style, supervision model and similar items. So he will describe his regulators once, but each plugin asks its own questions about matters like house style.